**Models supported by fallback credit**

Fallback credit, the Claude Platform beta (`fallback-credit-2026-07-01`) that credits cached input when a refused request is retried on a fallback model, supports ten models:

- `claude-fable-5-2`
- `claude-mythos-5-2`
- `claude-fable-5-1`
- `claude-mythos-5-1`
- `claude-fable-5`
- `claude-opus-5-6`
- `claude-opus-5-5`
- `claude-opus-5`
- `claude-sonnet-5-6`
- `claude-sonnet-5-5`

The retry that redeems a token must also use a model that is a permitted fallback for that particular refusal.